**Which setting gives the migration its own database connection?**

*Coming from self-hosted Claude Managed Agents 0.16.0. Everything, migration included, goes through a pooler in transaction mode. Is there a separate knob for the migration?*

Yes, and you need it. On an upgrade from 0.17.0 or earlier, the migration or the server fails if the migration connects through a pooler in transaction mode. Give the migration a direct connection to the database in the setting for your platform:

* **Kubernetes:** `migrate.database.url` in the server values file
* **Docker Compose:** `store.migrate_database_url`

Put the value in the new release's files. It's a connection string like any other, so the startup rules apply to it, such as naming the host and using `sslmode` instead of `ssl`.